**Q: My Cowork task list is cluttered with old experiments. How do I get rid of them, and are they really gone once I do?**

You can delete a Claude Cowork task at any time, in either of two ways. For a single task, click "⋮" next to it and choose "Delete." Alternatively, select tasks from your Tasks list and click the trash icon, which suits a larger cleanup.

Removal happens in two stages. The task disappears from your task history immediately. Deletion from Anthropic's backend storage systems follows within 30 days, in accordance with Anthropic's data retention periods, so the task can remain in backend storage for a while after it leaves your list.